**Q: So I got a deck back and it's kind of a mess: walls of text, bullets that don't match, fonts changing from box to box, a few lines I can barely read. Does Anthropic's pitch deck guidance have fixes for these?**

Each one appears in the Common Failures table of the pitch-deck skill, in the Pitch Agent plugin of Anthropic's financial-services repository. Unstructured text dumps are broken into bullets (✓, ×, •). For inconsistent bullets, the fix is to define a style once and apply it to all of them. Inconsistent fonts are handled by standardizing same-level boxes, meaning boxes at the same hierarchy level on the slide. Poor contrast between text and background calls for auditing every text element.